Creating a mind map, creating one from a template, deleting, duplicating, exporting, getting, listing and moving maps each correspond to a tool name in MindMeister's Claude plugin: `mm_maps_create`, `mm_maps_create_from_template`, `mm_maps_delete`, `mm_maps_duplicate`, `mm_maps_export`, `mm_maps_get`, `mm_maps_list` and `mm_maps_move`. These eight belong to the MindMeister MCP server, whose tool set also includes `mm_changes_apply`.